`aws_kms_key.retention` is the KMS key that encrypts a Claude Enterprise Frontier Safeguards (EFS) S3 bucket built with Terraform. Its settings include:

```hcl
enable_key_rotation      = true
customer_master_key_spec = "SYMMETRIC_DEFAULT"
key_usage                = "ENCRYPT_DECRYPT"
deletion_window_in_days  = 30
```

The key policy lets the bucket owner's account root administer it and lets S3 encrypt inventory reports with it. Consider who shares that AWS account: anyone able to create IAM roles, or holding wide S3 and KMS rights, can read transcripts, review files and file metadata, delete files and cut off Anthropic's access.